To check a financial model stored as an .xlsx file for errors, Anthropic's Claude for Financial Services repository (anthropics/financial-services on GitHub) offers a dedicated slash command. The user passes it the location of the workbook, as its argument hint `"[path to .xlsx model file]"` indicates. Its stated description is "Debug and audit a financial model for errors". This command is `debug-model`, and it belongs to the financial-analysis vertical plugin, one of the repository's bundles of skills, slash commands and data connectors.